Bullet points such as "bot explains membership" fill the planning doc for a science museum's visitor assistant. The marketing lead pictures two friendly sentences, while the developer pictures a full price table. Neither notices the mismatch, and nobody has mapped what happens when a visitor switches from tickets to birthday parties.

When outlining the ideal interaction for a Claude support chatbot, Anthropic suggests that it might be useful to write out the actual words of the exchange. Real lines give a sense of the ideal tone, response length and level of detail that Claude should have. Scripting the membership answer word for word would settle the museum's disagreement before any prompt reaches the Claude API.

A second aid, which customers sometimes find helpful, is an interaction flowchart. It shows possible conversation inflection points, the places where a chat can branch depending on what the user requests.